When a vending machine operator wants to know which placement contracts include an exclusivity clause, an account manager opens files one by one. The company's developer wants a search box instead, but the contracts exist only as long prose with no fields behind them.

What the developer needs is metadata extraction: pulling labeled facts out of documents automatically. That need is a key indicator for using Claude on legal documents. Claude can extract and categorize the parties involved, dates, contract terms and specific clauses, so that a large document set becomes easier to search, analyze and manage. It is especially useful for contract management, compliance checks and building searchable databases of legal information.

The developer names the wanted items in the prompt, such as host business, start date, commission terms and exclusivity clause, then stores Claude's extracted values as database columns.